Before spending a client's credits on a product video, a freelance ad producer wants to check the script length, models, segments and total cost in one view, and he asks why this arrives as a long block of text when other questions come as buttons. The QuickDesign skill's confirmation rules, in the quickdesign plugin of anthropics/claude-plugins-community, call this block Gate 1: the plan summary emitted before any paid generation. They tell Claude not to deliver it through `AskUserQuestion`, the tool that shows a clickable picker. Gate 1 is intentionally a long structured prose dump, because the user needs to see all parameters at once and not just a 4-option subset. Part of the example summary reads:

```
Script:      47 words → 24s total → 2 segments

Seg 1: 24 words / 12s — wide opener
Seg 2: 23 words / 12s — close reveal (reuse source ref, no edit)
```